Priya owns a landscaping company and already linked QuickBooks to Claude some time ago through the older QuickBooks connector. She now wants Claude to actually update her books and help with routine bookkeeping, and she wonders whether her existing link is the same thing her bookkeeper keeps recommending.

It is not. The Intuit QuickBooks plugin for Claude differs from the older connector in three ways. It runs on a new Intuit QuickBooks connector. It adds skills for common bookkeeping tasks. And it lets Claude both read and update the general ledger, which is the main record of a business's transactions. To get these, Priya adds the Intuit QuickBooks plugin from Plugins at claude.ai/plugins and signs in with her Intuit account. The plugin is available in the United States on all Claude plans, on web and desktop.